A landlord who manages four rental flats keeps every lease and notice as a Word document on her MacBook. She already drafts wording with Claude, but she is tired of copying text back and forth between windows and wonders whether Claude could work in the program itself.

The Claude plugin marketplace lists an extension for this, called Word (By Anthropic). It lets Claude interact with Microsoft Word on macOS, and the work it enables falls into four kinds: creating documents, editing them, formatting them and managing them. A new notice, a corrected lease clause and a reformatted heading all sit within that range.

The platform matters, since the extension is described for Word on macOS, which matches her laptop. To get it, she opens its marketplace listing and selects Add to Claude.